**Moving to unified Claude on Pro, Max, or Ultra**

*I'm on Max. Where do I switch on the merged chat and Cowork mode, will I lose my projects, and can I go back if I don't like it?*

You won't find a switch, because Pro, Max, and Ultra plans have no settings to enable for the unified Claude experience, the mode in which chat and Claude Cowork share one conversation. When your account moves over, your chats, tasks, projects, and settings come with you. The move is one-way on these three plans: once you're in the unified experience, you can't return to separate **Chat** and **Cowork** options. If the message box still shows both options, your account hasn't moved yet.